"Company context" is the term that the Common Room plugin's prospect skill uses for what the user's company sells and who it sells to, the latter being its ICP. The skill tells Claude to load it only when a step uses it, for fit, ICP or positioning, and to skip it for plain lookups. The first place to look is `Me.company`, which holds the company's name, domains and a summary. When that is empty, Claude is told to look the company up as an Organization, then search the web, and, if neither helps, to ask the user once per session.